**How to set up the credential for Safety Cases API message reads on Claude Platform**

On Claude Platform, reading a flagged message through the Safety Cases API (a "message read") requires an access token for flagged messages. Three different status codes can point back to that credential, so these steps cover all of them.

1. Obtain an access token for flagged messages. A Developer API key is the wrong credential: with one, every message read returns a 404 error.
2. Confirm that the token has the `flagged_messages:read` scope. Then confirm that the user or service account behind it has the admin role. These are the requirements to check on a 403 error.
3. Clear competing credentials from the environment. If `ANTHROPIC_API_KEY` or `ANTHROPIC_AUTH_TOKEN` holds some other credential, unset it:

```bash
unset ANTHROPIC_API_KEY
unset ANTHROPIC_AUTH_TOKEN
```

4. Check where the request originates. An organization with an IP allowlist has to send the read from an address on that list, which is the other check for a 403.
5. Replace the token when a read returns 401. That code means the credential is invalid, expired, or revoked. Get a new token, and unset `ANTHROPIC_AUTH_TOKEN` if the old one is still stored there.

A working token may still be unable to read particular messages. When only some reads return a lasting 404 on Claude Platform, one possible cause is that the message was sent with a user profile and your credential can't read such messages. Another is an `anthropic-user-profile-id` header that doesn't match the message.